"I fixed the prompt once and the score barely moved. What now?" The question comes from an engineer whose veterinary-clinic scheduling bot, built on the Claude API, keeps booking the wrong appointment length.

A single edit is only one round of what the `/claude-api hillclimb` workflow does repeatedly. Hill-climbing on an eval, meaning a fixed set of scored test cases, is a loop:

1. Run the eval.
2. Read the failures.
3. Change something in the codebase.
4. Run the eval again.

The cycle repeats until the score stops moving or the budget runs out. For the scheduling bot, one round might reveal that dental cleanings get short slots and lead to a prompt edit, and the rerun shows whether that edit helped. The engineer still decides what may be changed, how many rounds to run and when to stop.